**Is there ever a turn where the commerce-agents shopping agent shows a plan with no products in it?**

There is one, and the `planning-goals` skill in anthropics/commerce-agents limits it to cases where the steps themselves are in doubt: the customer asks where to start, or the goal cuts along more than one line. On that framing turn, Claude calls `present_plan`, the tool that displays a plan, with step labels and the budget split and no items. It is the one turn the plan goes out without products. Claude's accompanying text asks the single question that would most change the outline, and the items follow on the next turn. The skill adds that the question does not go out without the plan.